A fund administrator ran data collection across a dozen wallets in Tres Finance. Most show fresh data, but two look unchanged, and the short result he saw in chat names no particular wallet. The `tres-data-collection-commit` skill in the TRES Finance plugin for Claude Code explains that partial failures are possible: a commit, the run that pulls on-chain data for onboarded wallets, can succeed for some wallets and fail for others.

The `triggerCommit` mutation that starts the run returns a top-level `status` and `message`, and these give only the summary. To investigate the two wallets, he needs the deeper diagnostics, which live in the TRES UI under Data Collection logs. That is the place to look when the overall result does not explain a gap.